Square brackets form a glob pattern in a shell, which matters when a Claude Managed Agents (beta) stream request is assembled on the command line. There are two ways to handle it: put the URL in quotes, or write the brackets in percent-encoded form, `%5B%5D`. The parameter affected is the one that opts a connection in to live previews, `event_deltas[]`, which becomes `event_deltas%5B%5D` when encoded.